**Q: Someone told me designers at Jane Street now write code that ships. Is that true?**

That matches what Anthropic's case study on Jane Street reports. Designers at the trading firm often write production-ready code for features and hand it directly to developers to merge, so developers still perform the merge step. The case study uses this as evidence that use of AI has spread well beyond the research teams, in an organization where Claude is deployed nearly wall-to-wall. Within research itself, Jane Street is bringing agents deeper into the work as their results become more reliable.